Building a streaming parser for Claude Opus 4.7 calls for care about which Claude API guidance to follow. Structured outputs on Claude Mythos Preview and models with a version of 5.5 or lower stream in smaller pieces than on later models. The published streaming behavior targets those later models in four places: "Streaming structured outputs", "Streaming strict tool calls", and the remarks about strict (`strict: true`) tool inputs found in "Streaming messages" and in "Fine-grained tool streaming".